A supply-chain security vendor already has tooling for Merkle-tree logs and wants to calculate proofs locally for its Access Transparency events, without asking a server for each one.

The transparency log (beta), read through the Compliance API, allows this. It follows the C2SP tlog-tiles format, which serves static, cacheable tiles of hashes. Hash tiles are the primary interface, and the proof endpoints are a convenience. From the tiles, a tlog-tiles client can compute inclusion proofs, showing that an event is in the log, and consistency proofs, showing that the log only grew. The client must support ECDSA note keys.

A generic client needs a thin wrapper that adds these to its requests:

- The `x-api-key` header.
- The `anthropic-version` header.
- The `organization_id` parameter, when the key is a parent-organization key.